**Our support team uses Claude Code, not Cowork. Is Anthropic's Customer Support plugin Cowork-only?**

No. The Customer Support plugin in Anthropic's knowledge-work-plugins GitHub repository is designed primarily for Cowork, Anthropic's agentic desktop application, but it also works in Claude Code. A team on Claude Code can use it.

The plugin is aimed at support teams and provides five kinds of help: ticket triage, escalation management, response drafting, customer research and knowledge base authoring. In practice that covers sorting an incoming ticket, looking up the answer to a customer's question, writing the reply, handing a problem to engineering or product, and turning a solved issue into a help article.